An auction house turns cataloguers' notes into lot descriptions with the Claude API. The job runner gives every failure five more attempts, so a single bad job produces six identical errors before anyone hears about it.

The client-side (4xx) statuses are where those attempts are wasted. Six of them are not retryable, and only 429 `rate_limit_error` can be. Even a 429 is not retryable when a monthly spend cap caused it.

```python
NOT_RETRYABLE = {
    400: "invalid_request_error",
    401: "authentication_error",
    402: "billing_error",
    403: "permission_error",
    404: "not_found_error",
    413: "request_too_large",
}
```

When a response has a status in this table, the runner should fail the job at once and report it. A 429 caused by too many requests can still go through the retry path, as can the server-side 500 `api_error` and 529 `overloaded_error`.